**Briefing: Claude Code and Claude Cowork at Airtree**

Airtree, a venture capital firm, has used both Claude Code and Claude Cowork. Partner Jackie Vullinghs told Anthropic what part each played.

*Claude Code came first.* Over the winter break, a few employees got hooked on it. They created Skills to automate routine tasks and to clear items on their to-do lists that never got done, and Vullinghs said the productivity improvements were dramatic. People in the investment and operations teams who aren't technical began using it seriously. The limit was the terminal: onboarding the whole team to it felt hard, and Vullinghs called it a technical barrier the firm needed to remove.

*Claude Cowork reached the rest of the firm.* Cowork is built to offer agentic capabilities for non-technical knowledge work. A user gives Claude access to local files, and Claude completes tasks autonomously. It came out in January, and Vullinghs credited its accessible UI with making it easy for the team to onboard and reach its "a-ha moment."

*The two products also work together.* Vullinghs used Claude Code to build a personal CRM and connected that CRM to Cowork. This fits a general finding that Vullinghs stated directly: "Claude Cowork's value scales with the number of systems you connect it to."